The S&P Global plugin is a partner-built finance plugin for Claude that brings Capital IQ Pro into Claude's context. Its skills include company tear sheets, industry transaction summaries and earnings call previews. Anthropic announced it with its Cowork updates for finance, as one of two partner-created plugins, the other coming from LSEG.